The agent defined by the Field monitor quickstart for Claude Managed Agents carries a label naming its template. That label is the pair `template: field-monitor`, written in the YAML frontmatter of the agent definition file `agent.md`. It is the only item nested under the frontmatter's `metadata` key.

```yaml
name: Field monitor
metadata:
  template: field-monitor
```